An editor who manages several freelance writers keeps getting drafts that miss the guidelines his team has settled on, and he also has outlines and finished pieces to produce himself each week. The GrowthX plugin for Claude covers both jobs, according to its listing in the Claude plugin marketplace. The listing says the plugin is used to write and edit briefs and articles, which covers his own writing. It also says the plugin is used to check drafts against the workspace's Learned Rules, the listing's name for the rules that a draft is compared with. That check is the part that fits the freelancers' submissions. Both the writing and the checking happen through the GrowthX connector, as the listing at claude.com/marketplace/plugins/growthx describes.